**Comparing funding-digest and earnings-preview-single in the S&P Global Plugin for Claude**

Two skills in the S&P Global plugin for Claude, listed in the Claude Marketplace, differ in scope, in format and in what they examine. The funding-digest skill surveys deal activity, while earnings-preview-single prepares a reader for one company's earnings.

| | funding-digest | earnings-preview-single |
|---|---|---|
| Scope | Sectors or companies that a user watches | A single company |
| Output | A one-page PowerPoint slide | A concise 4-5 page equity research earnings preview |
| Material covered | Recent funding rounds and notable capital markets activity | Most recent earnings transcript, competitor landscape, valuation and recent news |

The plugin's listing gives an example prompt for each kind of task. For an industry deal flow digest, the example is "What deals closed in AI/ML this month?" That prompt produces a single-slide .pptx that summarizes recent funding round activity across the sector and includes key takeaways.

For previewing earnings before they are released, the example is "Prep me for Salesforce's Q3 earnings". The listing says the result is a research report covering recent performance, the competitor landscape, consensus estimates and key themes to watch.

The AI/ML question concerns a whole sector and comes back as one slide. The Salesforce request concerns one company and comes back as a research report. In both examples, the listing names S&P Capital IQ as the origin of the data.